Uploading a skill doesn't give a person the right to unblock it after skill and plugin scanning flags it as malicious in a Claude Enterprise organization. That takes being an Owner or Primary Owner, or holding a role with **Libraries** set to "Can manage." Someone with that permission goes to the Customize tab or to Organization settings > Plugins & skills and, on a blocked or warned skill or plugin where the option appears, selects "Allow anyway." The reverse action, available afterward, is "Revoke."